Voice mode in Claude is a spoken conversation: you talk, Claude talks back, and the keyboard is never needed. If Claude starts heading somewhere you did not intend, you can interrupt it mid-sentence. You can also ask your next question the moment it occurs to you, the way you would when talking with a person.